**What automatic and manual renewal have in common**

Whether a scheduled job or a person renews an MCP tunnel's server certificate, two things hold on Claude Platform (the feature is in research preview): the signer is the existing CA, and the proxy picks up the result by hot-reloading its Secret mount. Only the location of the CA differs between the Helm modes. A manual operator uses the retained files `data/ca.crt` and `data/ca.key`, never freshly generated ones. Under programmatic access the CA sits in the Secret, where local signing, free of API calls and limited to chart-granted RBAC, is done by the `-cert-renew` CronJob.